**Q: AI Fluency Index: what does it measure?**

Anthropic's AI Fluency Index measures 11 observable behaviors, and it does so across thousands of Claude.ai conversations. The purpose is to understand how people develop skills for collaborating with AI.

The index is presented in "Anthropic Education Report: The AI Fluency Index", one of four Anthropic Education Reports in Claude Academy's "Collaborating with AI" collection. That same collection also has a tutorial, "The 4 Ds of AI Fluency — Behavioral Indicators", which lists the AI fluency behaviors cited in the Anthropic Education Report and describes what each one looks like, with tactics to try at work.